Because only you hold the certificate your proxy presents, parties in the middle of the path cannot open the Model Context Protocol (MCP) requests and responses exchanged with Anthropic's back end. That includes Cloudflare, the transport provider, which receives connection metadata but not readable payloads, and any other intermediary. In the research-preview MCP tunnels on Claude Platform, this back-end-to-proxy encryption layer is called inner TLS.